Since the SPIFFE Workload API makes the requester name the audience at the moment a token is fetched, a workload federating with Anthropic has to state `https://api.anthropic.com` in whatever retrieves its JWT-SVID (the signed identity token it presents for Claude API access). There are two workload-side places for it. Code that talks to the Workload API passes the audience in its `FetchJWTSVID` call, and a deployment built on spiffe-helper sets it as `jwt_audience`.